**Q: Say my MCP server is at `https://mcp.example.com/v1/mcp` and publishes no OAuth metadata of any kind. I assume Claude.ai then guesses endpoints under my `/v1/mcp` path?**

A: It does fall back to defaults, but they are relative to the server's origin, not its path. The draft announcement in Anthropic's anthropics/claude-ai-mcp repository (effective January 8, 2026) covers this case: the server has no Protected Resource Metadata (PRM), and root-based discovery at `/.well-known/oauth-authorization-server` also fails. The client then uses the default endpoint conventions from the 2025-03-26 Model Context Protocol (MCP) authorization specification:

- Authorization: `https://mcp.example.com/authorize`
- Token: `https://mcp.example.com/token`
- Registration: `https://mcp.example.com/register`

The `/v1/mcp` segment appears in none of the three URLs.